A data scientist at an electric-utility vendor accepted her invitation to the company's Claude Platform organization as a developer, but she has no access to the project that summarizes outage reports. Her manager has been pasting results into chat for her.

Organization users and developers must be added to each workspace explicitly, and an admin does that on the Members page of the Claude Console:

1. Open `platform.claude.com/settings/members`.
2. Click **Add to workspace**.
3. Pick three things: the outage-reports workspace, the organization member, and her workspace role. Workspace Developer lets her create and manage API keys and use the API.
4. Confirm by clicking **Add to workspace** again.

These steps don't apply on Claude Platform on AWS or Claude Models on Google Cloud (Anthropic managed), where the cloud's IAM (identity and access management) controls access.